**Who does what in four of Anthropic's thinking examples for the Claude API**

Thinking is Claude's reasoning toward an answer. One way to read Anthropic's examples on the subject is to separate what the developer's code does from what results.

| Example | What the developer's code does | What results |
|---|---|---|
| Build an agent that thinks across tool calls | Builds a small inventory agent | An agent that reasons between tool calls and keeps the reasoning from one turn to the next |
| Reminding a quiet agent to send progress updates | Counts silent tool-calling steps, then sends a turn-scoped system message | A request to Claude for an update |
| Comparing effort levels | Sends the same prompt at each effort level | Tokens and time to compare, level by level |
| Streaming thinking summaries | Displays content as it arrives | A summary of Claude's thinking on screen |

A silent tool-calling step is one in which the agent uses tools without saying anything, and the tally of such steps is the trigger for the reminder. A turn-scoped system message is a system message whose scope is a turn. Effort is a setting with several levels, and holding the prompt fixed lets a developer see how the levels differ in cost and speed.

The second and fourth rows both concern what a waiting user learns, by different means. In the second, the application asks Claude to report progress. In the fourth, it shows a thinking summary as that summary arrives.